**`BetaManagedAgentsDeletedVault`**

`BetaManagedAgentsDeletedVault` is the object that the Claude API returns from its beta Delete a Vault endpoint, `DELETE /v1/vaults/{vault_id}`. It serves as confirmation of a deleted vault and has three fields: `type`, `vault_id` and `id`. The `id` field is deprecated in favor of `vault_id`, so the two fields to rely on when handling the response are `type` and `vault_id`.